**Two prerequisites for the Claude Desktop status line**

No line of organization text appears above the message box in Claude Desktop on third-party (3P) by default, even if a status line program is already installed on the device. Two things have to be true first. The app must be version 4.4212.0 or newer, and the configuration must include the key that switches the feature on and names the program to run. That key is `sessionStatusLine`.